A machine learning engineer has just scored the sample support agent and wants to start tuning a tool description. He expects to write a conversion script first, so that the tuning tool can read his scores.

No conversion is needed. In Anthropic's single agent loop kit (GitHub repository anthropics/single-agent-loop-kit), the runnable example lives in `examples/support-desk`, a small support agent with a router and six subagents. Its eval runner writes the same results layout that the Claude Code command `/claude-api build-eval` uses. Because the layouts match, `/claude-api hillclimb` and its report work on the example's results directly. The kit uses `/claude-api hillclimb` for tuning a skill or tool description when a fold, the conversion of a subagent into a skill and tools in the main agent, comes up short.